**Worked example: a prompt that builds a retrieval index**

A developer tunes the prompt that a Claude-powered app uses to build a retrieval index. The eval never scores the prompt directly. It scores reads against the finished index. Because index generation is stochastic, the same prompt yields different indexes, and that run-to-run variation may outweigh the noise of scoring. Memory stores and synthesized corpora share this structure.

*Measure the floor.* Before the first round of edits, the developer rebuilds the baseline index two or three times without touching the prompt and scores each build identically. Whatever spread appears is the minimum that one edit must beat.

*Interpret it.* Figures from a real climb give a sense of scale: three builds from one unchanged prompt covered roughly 7 points, whereas rescoring noise on the train mean sat near ±1.4. That climb had compared all its edits with a lone baseline build, which left it unable to separate any edit from the default.

*Respond.* If this developer's spread is similarly larger than a single edit could plausibly produce, two options exist. One is to build K indexes for each variant and compare build-pooled means. The other is to move the lever closer to the score. Repeating the eval more times over one index does not help, since those repetitions never sample a second build.

*Prefer visible evidence.* Given a choice of evals, the developer favors one where a tool-call trace or a reused artifact shows why a variant won. A bare score difference cannot be attributed and may fail to generalize.